**Q: Where do my Chat conversations in Claude Desktop on third-party (3P) actually go? I assumed the history was backed up to a server somewhere.**

A: It isn't. Chat history in Claude Desktop on 3P is stored on your device. Nothing is synced to a server, and no server-side index of past conversations exists.

Storage and inference are separate matters, though. Chat conversations run against the inference provider your organization configured, so the conversation itself is sent to that provider. Whatever Claude reads during the chat, such as a file you attach, becomes part of the conversation and therefore goes to the provider too. The record of past chats stays local, while the content Claude works on travels to the configured provider.